"The permission is right there in the policy," says Dele, who administers AWS for a media studio. Claude still gets a 403 from S3 when an editor asks it to fetch footage metadata, and granting the permission a second time changed nothing.

Claude reaches the role through Claude Tag's federated agent access. When the AWS role or Google identity already has the needed permission, three other causes are worth checking:

* **Revoked AWS sessions.** After a role's sessions are revoked, AWS denies requests until Claude signs in again, which Claude does within about five minutes if AWS keeps answering 403.
* **Another AWS policy.** A bucket policy, permissions boundary, or service control policy might deny the action.
* **No token.** Claude's requests might arrive without credentials, for example when an allowed domain entry, which attaches no credential, covers the same host.